**Why an uninstalled plugin may show only its entry's fields**

A user browsing a Claude Code marketplace may find that a plugin's details from `plugin.json` are missing until the plugin is installed. The cause is where the files live. For most source types, Claude Code cannot read `plugin.json` ahead of install, so only the fields on the `marketplace.json` entry appear. The single exception is an entry whose plugin files sit inside the marketplace, which means an entry with a relative-path source.